`ANTHROPIC_BASE_URL` decides where the `anthropic-managed-agents-*` headers land when a self-hosted Claude Managed Agents server uses the Claude API for model calls: if it names a proxy or gateway, the headers are delivered there. Their values are session, agent, and environment IDs that your own server generated. Such an ID contains neither a name nor any content, but the moment your server created it is encoded in it.